Reviewing the activity log, a compliance officer at a hospital supplier sees that a team lead who is not an admin renamed and archived a usage report. She suspects a permissions mistake.

Smart Reports activities in the Compliance API (GET `/v1/compliance/activities`) recognize a role called the delegate: a member the organization has allowed to run reports on a limited scope. For a report the delegate ran, that person can do what an organization admin can in these events:

- archive it (`claude_insights_report_archived`)
- rename it (`claude_insights_report_renamed`)
- permanently delete it after it is archived (`claude_insights_report_deleted`)
- change who it is shared with (`claude_insights_report_sharing_updated`)
- submit feedback on it (`claude_insights_report_feedback_submitted`)

If the team lead is the delegate who ran that report, both actions are expected. She can confirm by checking each event's `actor` and `report_id`.